**The token as the unit of capacity and cost on Claude Opus 4.7**

Limits and prices for Claude Opus 4.7 are all stated in tokens, the pieces into which a tokenizer divides text. How much prose a token count represents depends on the tokenizer. The current one arrived with Claude Opus 4.7, and on it a million tokens holds about 555k words, or around 2.5M Unicode characters. Models released before Claude Opus 4.7 fit roughly 750k words into the same million. Anthropic also gives a rule of thumb that 200k tokens is about 150k words; that ratio matches the 750k figure, so the 555k figure is the one to apply to Claude Opus 4.7.

**Capacity.** The context window is 1M tokens. A request may contain text and images, and the reply is text. Over the synchronous Messages API, that reply can run to 128K tokens, or approximately 71k words at the current ratio. The Message Batches API lifts the output ceiling to 300K tokens. That larger limit is in beta and applies only with the `output-300k-2026-03-24` beta header.

**Cost.** A token's price on Claude Opus 4.7 depends on how it is handled. MTok means one million tokens.

| Handling | Price per MTok |
| :-- | :-- |
| Input, base rate | $5 |
| Output, base rate | $25 |
| Prompt cache write, 5 minutes | $6.25 |
| Prompt cache write, 1 hour | $10 |
| Prompt cache read | $0.50 |

Both kinds of cache write cost more than plain input, while a read costs one tenth of it on this model. Other models can have a different read rate. Batch requests take 50% off input and output alike, which brings the base rates to $2.50 and $12.50.